A team that already has its own handoff format keeps it when Claude writes the oncall handoff report. The format can come from a playbook, a runbook, an imported custom-instructions doc, the oncall memory, or someone in the channel. Without such an override, Claude is told to work from a standard skeleton: take its headings, fill each one according to the guidance beneath it, and remove both the guidance and any empty sections. That skeleton is the file `references/template.md`, part of the `oncall-handoff` skill in the claude-tag-oncall plugin (repository anthropics/claude-tag-plugins).